Before signing off on a budget for a wedding-speech writing service, the co-founder who handles finances asks a pointed question. The developer has been measuring prompts in advance with Claude's `messages/count_tokens` method, and has mentioned that the total may include tokens that nobody on the team wrote. Does the company pay for those?

It does not. A count from the token counting endpoint might include tokens that Anthropic adds automatically for system optimizations. Those system-added tokens are not billed, because billing reflects only the developer's own content.

For the budget, this means that `input_tokens` from the endpoint works as a planning figure and shouldn't be taken as the exact billed quantity. A second reason points the same way: the count is an estimate, and the input tokens used when the message is actually created might differ by a small amount.